Subagents let Claude fork into a fresh context window to isolate work on a specific task. Anthropic's April 2026 agent harness article said that Claude is getting better at knowing when to do this. It reported that with Opus 4.6, the ability to spawn subagents improved results on BrowseComp, a benchmark of agents' ability to browse the web, by 2.8% over the best single-agent runs.